Jobs for a blogging platform's maintenance agent come in two sizes. Some are tiny, such as fixing the typo a linter just reported. Others are large, such as rebuilding the comment system. The developer wonders whether a stronger model should be consulted at every step of both.

It should not. With Claude Platform's advisor tool (beta, header `advisor-tool-2026-03-01`), an executor model calls a higher-intelligence advisor model, and the first call contributes most of the value because the approach hasn't crystallized yet. Anthropic's suggested timing block for the executor's system prompt scales the calls to the task:

- Tasks longer than a few steps get at least one call before committing to an approach and one before declaring done.
- Short reactive tasks, where the tool output just read dictates the next action, need no repeated calls.

The comment-system rebuild falls under the first rule. The linter fix falls under the second.